**Q: What does typing `ultrathink` in Claude Code do these days? And why does the word only sometimes turn rainbow?**

Claude Code 2.1.311 changed `ultrathink` in the interactive terminal to run its turn at xhigh effort on Opus 5.5, Sonnet 5.5, Haiku 5.5 and Fable 5.1 through Anthropic's API. If you type it while Claude is already working, it raises the effort for the rest of that turn. The same release tied the rainbow coloring to that effect. The rainbow now appears only where the keyword can raise effort, and it doesn't appear when the word is quoted or is part of a file path.